A tabletop-campaign app lets game masters pick a Claude model from a dropdown. Its developer is adding a "remember my campaign" switch and wants it enabled only for models that can use it.

The switch maps to memory stores, the beta Claude Managed Agents feature that persists text documents across sessions. Twenty model IDs are supported:

- Haiku: `claude-haiku-5-5`, `claude-haiku-4-5-20251001`
- Sonnet: `claude-sonnet-5-6`, `claude-sonnet-5-5`, `claude-sonnet-5`, `claude-sonnet-4-6`
- Opus: `claude-opus-5-6`, `claude-opus-5-5`, `claude-opus-5`, `claude-opus-4-8`, `claude-opus-4-7`, `claude-opus-4-6`, `claude-opus-4-5-20251101`
- Fable: `claude-fable-5-2`, `claude-fable-5-1`, `claude-fable-5`
- Mythos: `claude-mythos-5-2`, `claude-mythos-5-1`, `claude-mythos-5`, `claude-mythos-preview`

The developer can check each dropdown entry against these exact IDs, noting that two carry a date suffix: `claude-haiku-4-5-20251001` and `claude-opus-4-5-20251101`.